**Proving that self-hosted Claude Managed Agents tools run in a sandbox**

*How can I tell whether the agent's bash commands are hitting a container or my actual machine? I'm on the Docker Compose stack.*

Have the agent report where it is. Open the session's chat with `ant beta:sessions connect "$SESSION_ID"` and send:

```text
Run `hostname` with the bash tool and tell me the output.
```

On the Compose stack, the hostname in the reply begins with `cma-sandbox-`. That value is the name of the sandbox container that executed the command, so seeing it confirms that the tool call happened inside a sandbox and not directly on your machine. To cross-check, run `docker ps --filter label=cma-server.sandbox` in your Compose terminal and look for the reported container.